**Q: So our admin connected a service by going through its OAuth sign-in and saved it in our Claude Tag bundle. I'm curious what our self-hosted proxy actually receives for that service. Is it a password or something else?**

It receives an access token. For a service your organization signed in to with OAuth as a bundle credential, Claude Code's self-hosted Agent Proxy gets that service's access token.

A bundle holds the credentials you save in Organization settings > Claude Tag, and Anthropic stores them. Those settings are one of three sources the proxy can draw on when it adds a credential to a session's request; the other two are the proxy's secrets file and its own cloud identity.